# Questions and answers: Legora's research, drafting and listing terms

**What does Legora search when it does legal research?**
Legora, a legal platform sold through the Claude Marketplace, says in its listing that the research capability searches across regulatory sources and case law.

**How are research results arranged?**
The listing says that findings come back organized by jurisdiction.

**Which documents can Legora draft?**
Agreements and memos are the two kinds named. The listing's wording is "Generate first drafts of agreements and memos that reflect your firm's own conventions."

**Are these described as finished documents?**
No. The description promises first drafts, written to reflect the conventions of the user's own firm.

**Does Anthropic vouch for these descriptions of research and drafting?**
It does not. The Marketplace listing states that responsibility for product descriptions and product content rests with providers, and that Anthropic gives no warranty that provider content is accurate, complete, or error-free.

**Which terms apply to someone who runs a search or generates a draft in Legora?**
Using the product counts as agreeing to comply with the provider's terms of service, and so does purchasing, deploying, or accessing it. The same agreement covers the terms of any applicable open source software licenses that come bundled with Legora.